Claude Pro, Max, and Ultra plans bought on the web renew on their own until the subscriber cancels. Each renewal comes with an invoice from Anthropic. A person paying monthly sees one each month, while a person on an annual plan sees one per year. This recurring renewal invoice is called the subscription invoice, and it is a separate type from plan change invoices and usage credit receipts.